A reporting specialist compares two platform listings for a client. One fund name appears in capitals with a comma in the first and in lowercase without it in the second, and he wonders whether they belong on one line.

The alts-brief skill in Anthropic's Claude for Financial Advisors plugin settles this before anything is merged, because a wrong merge puts one fund's figures under another's name. Two positions are the same fund, sharing a row, only when the names match once case, spacing and punctuation are set aside, with the same fund number or series, and the same share class or none stated by either. A pair that passes is merged by rule, and the advisor is not asked to confirm. Names that miss only on number, class or a legal suffix are unresolved. Names that differ beyond that are different funds, and nothing is asked.